# Worked example: a helper that feeds API output into a follow-up request

Suppose a contributor to Anthropic's anthropic-sdk-rust repository writes a helper that takes a caller's list, adds output from the Claude API to it and sends another request. The repository's CLAUDE.md sets language-independent rules for all client libraries, and in them a helper is hand-written public code built on the generated client. Those rules shape each step.

1. **The caller's list.** The helper copies it before adding anything, because a helper never changes a list or map that the caller passed.
2. **The API output.** It goes across as raw data. Had the helper rebuilt it from typed properties, any part this SDK version doesn't model would be lost.
3. **An unfamiliar variant.** The response contains a union variant that the helper doesn't know. The helper handles the known cases and passes this one on untouched, since the API adds variants, enum members and fields. Only a permission or security decision would act differently, by treating the unknown value as a denial.
4. **Optional values.** For a value it means to omit, the helper leaves the key out and does not send `null`, which the API can treat differently. An empty list is kept as a real value and isn't read as absent.
5. **Headers.** A header holding a list is appended to and de-duplicated. A header holding one value is replaced, so it is never sent twice.
6. **Retries.** If the helper has a retry loop, it follows the client's rules: 408, 409, 429 and 5xx are retryable, and the delays have jitter and a cap.